**The `frameDomains` console line for custom connectors**

When an MCP App view in Claude opens, a browser console line that begins with `[mcp-ext-apps-host]` and names `frameDomains` reports what Claude did with the declared origins. For a custom connector, one that a user adds by URL, this line shows whether embedded sites are available where the view opened. Only a limited set of organizations has them, and not in every conversation. After the test steps, your organization may lack access if the connector counts as custom, Claude asked nothing about the origins in the approval request or beside the view, and the view opened without the site. All three must be true.